A freelance web developer has a browser-based Zoom meeting page that can split attendees into small groups. Before handing it to the client, he wants a short checklist for making that code sturdier.

The breakout-rooms reference in the Zoom plugin's meeting-sdk skill (anthropics/knowledge-work-plugins) gives three best practices, each illustrated with Zoom Web SDK code.

First, check support before creating rooms: call `ZoomMtg.BreakoutRoom.getBreakoutRoomOptions` and continue only when `response.result.isSupportBreakoutRoom` is true. Second, check a user's status before assigning them: `ZoomMtg.BreakoutRoom.getUserStatus` returns `attendeeStatus`, and a value of 3 (IN_BO) means the person is already in a room and should be moved instead. Third, handle errors according to the method that failed: switch on `error.method` and inspect `error.errorMessage` to choose the message shown to the user.

These three points, covering support, status and failures, make up his review list.